Amateur astronomers chat for an hour at a time with a telescope-setup assistant built on the Claude Messages API. Most turns are quick lookups, but diagnosing a blurry image deserves harder work from the model. The developer wants to dial that work up for some turns without paying again for the long conversation so far.

The dial is effort, and it can be varied within a conversation in two ways that behave differently with prompt caching, the reuse of an already-processed prompt prefix. Changing the top-level effort mid-conversation can invalidate all or part of the cache. The per-message form of effort keeps the cache, but only on the models and `thinking` settings that accept it.

So the developer confirms that the app's model and `thinking` setting accept per-message effort, uses that form, and checks that `cache_read_input_tokens` remains nonzero afterward.